Three agents at a marina-booking service use the same berth-availability and tide-lookup tools. A developer has been copying the definitions between agent files, and the copies have drifted apart.

`ant apply`, the `ant` CLI command that creates Claude API resources from files, lets an agent's `tools` list name files. There, a path or glob points at YAML or JSON files, not at resources. Each file holds one tool or a list of tools, and its contents are inserted at that position in the list. Both tools can share `agents/tools/marina.yaml`, which each agent's frontmatter includes:

```yaml
tools:
  - ./tools/marina.yaml
```

The location matters. A file directly in `agents/` would be read as an agent, and `ant apply` refuses to insert a file that it would also read as an agent. A subdirectory such as `agents/tools/` avoids the conflict. A path that matches nothing is an error.